**Q: I've set up MCP connections for Claude. Do skills replace those, or do I have to pick one?**

Neither replaces the other, and you can use both together. MCP (Model Context Protocol) connects Claude to external services and data sources. Skills are folders of instructions, scripts, and resources that provide procedural knowledge, meaning instructions for how to complete specific tasks or workflows.

In combination, MCP connections give Claude access to tools, while skills teach Claude how to use those tools effectively. If Claude can't reach a service, that is a job for MCP. If Claude can reach it but needs to follow your team's conventions there, that is a job for a skill.